**Q: Before I spend an afternoon writing regexes for the `ant` worker's log lines, is there a machine-readable output mode?**

There is, so you can skip the regexes. The `ant` CLI worker that serves a `self_hosted` environment in Claude Managed Agents (beta) has a `--log-format` flag that sets the log output format. You've been seeing the default, `text`. The value meant for structured log ingestion is `json`:

```bash
ant beta:worker poll --log-format json
```

Omitting the flag leaves the worker on `text`, so JSON output is something you request when starting the command.